The `/brand-review` command runs the brand-review skill in the marketing plugin of Anthropic's knowledge-work-plugins repository. The skill checks marketing content against brand voice, style guidelines and messaging standards, and it tells Claude to present the result in four parts. In order, they are Summary, Detailed Findings, Revised Sections, and Legal/Compliance Flags.